Ruben maintains an internal library that four other teams import. He is tempted to ask Claude Code to modernize the whole thing in one request, though he worries about reviewing such a large change, about breaking those teams' code, and about justifying the work to his manager. Three refactoring habits in Claude Code match those worries. Doing the refactoring in small, testable increments means he can take one module, run its tests, and only then move on. Requesting that changes maintain backward compatibility when needed covers the teams that depend on the library, so he should say so in the prompt. Asking Claude to explain the benefits of the modern approach gives him reasons he can weigh himself and pass along.